After finishing a round of test cleanups, a QA engineer named Tobias has three Claude Code cloud sessions to remove at claude.ai/code. One is open on his screen, one sits further down the sidebar, and one he archived last week. He wonders whether the archived one has to be restored first.

It doesn't. Cloud sessions, which are Claude Code sessions running on cloud infrastructure, can be deleted from three places, each through a **⋯** menu:

* For the open session, he opens the **⋯** menu next to the session title and selects **Delete**.
* For the one in the sidebar, he hovers over it, opens its **⋯** menu, and selects **Delete**.
* For the archived one, he goes to the archived sessions list, hovers over it, opens its **⋯** menu, and selects **Delete**.

He is asked to confirm before each deletion, and none of them can be undone.